`session_thread_id` narrows what a `user.interrupt` does to an advisor consultation in Claude Managed Agents (beta). With the advisor thread's ID, only that consultation is abandoned. A session-level interrupt sent mid-consultation terminates the advisor thread, and no advice is delivered. A consultation that fails or is interrupted never makes the agent's turn fail; the agent gets a generic failure notice and proceeds. Advisor models, which the primary thread consults for guidance, aren't available on Amazon Bedrock.